A furniture maker's new head of IT asks a developer for a one-off security review of the company's Claude Enterprise setup. The review script must look at a great deal and must be unable to change anything by accident.

The Enterprise Admin API key scope meant for security audits is `read:org_audit`. It is read-only, so a key holding just this scope cannot alter roles, plugins or the IP allowlist.

Two points shape the request. First, only the primary owner can create a key with `read:org_audit`. An organization owner is limited to Compliance API scopes and has to ask the primary owner. Second, the scope shows more than configuration: where the Compliance API is enabled, it reads members' chats, files, projects, artifacts and session transcripts. The developer should say so plainly when asking the primary owner for the key.